The IDC Business Value Solution Brief for Claude Code, which Anthropic sponsored, reported where four U.S. organizations saved time with Claude Code. IDC described the savings as spread across the software development life cycle. Time was freed on tasks such as repetitive coding, design, debugging, and testing, and the study showed developers redirecting their time, with less of it spent on boilerplate.